A 403 response while validating a plugin marketplace `.zip` through the Plugins API calls for a look at `error.details.error_code`. Of the two codes particular to Validate Plugin Marketplace Archive (`POST /v1/organizations/plugin_marketplaces/validate_archive`), the one tied to status 403 is `sandbox_egress_restricted`. The endpoint can return the general HTTP errors too, so the status alone does not identify this code. Claude Enterprise organizations can use the endpoint, while HIPAA-readiness organizations and Claude Platform (Claude Console) organizations cannot.